**The response hit `max_tokens`: where is the token?**

After a long turn stops at its output limit, the value needed to continue is nested under the stop details rather than placed among the content blocks:

```json
"stop_reason": "max_tokens",
"stop_details": {
  "type": "max_tokens",
  "resumption": { "type": "available", "token": "Er0BCkYIBxgC..." }
}
```

The type `available` signals that a token is present. Only complete blocks appear in the same response's `content` array. This layout, with the token in `stop_details.resumption`, belongs to Resumable Messages, the Claude API beta turned on with the `resumption-2026-10-08` header.